**Q: `stream.getVideoMaxQuality()` returned 3 in my Zoom Video SDK web app. Meaning?**

A 3 means 720P. In the Zoom Video SDK for Web, `getVideoMaxQuality()` is a method on the media stream that returns the maximum video quality as a number. The Zoom plugin's video-sdk/web skill, in Anthropic's knowledge-work-plugins repository, maps the five values as follows: 0 is 90P, 1 is 180P, 2 is 360P, 3 is 720P and 4 is 1080P. The skill shows the call as part of checking HD capability before enabling it.

```javascript
const stream = client.getMediaStream();
const maxQuality = stream.getVideoMaxQuality();
// 0=90P, 1=180P, 2=360P, 3=720P, 4=1080P
```